**`status.healthy` and your Anthropic account team**

`status.healthy`, which the Claude Admin API returns for a customer-owned storage bucket (beta header `efs-2026-10-01`), calls for a message to your Anthropic account team at two points. At `false`, tell them at once, one time for each failure, since Sealed Safety Data that doesn't reach the bucket might be lost. At `true` after a failure, report that the bucket works again, which lets them confirm whether Anthropic needs to recover data from the time it failed.